**Q: I added `"customEndpoint"` to `allowedProviders` so the team can use our LLM gateway with Claude Code. That should let any gateway URL through, right?**

No, listing it isn't enough. In Claude Code's managed `allowedProviders` setting (v2.1.285 or later), `"customEndpoint"` covers API traffic sent to another host, and such a session needs a pin. A pin is a value set in a managed `env` block, here for the variable that names the host, such as `ANTHROPIC_BASE_URL`. Claude Code admits the session only for that exact value.

```json
{
  "allowedProviders": ["customEndpoint"]
}
```

A gateway sign-in's URL needs a pin too, and it has a second way to get one: the `forceLoginGatewayUrl` value in the machine's own managed settings also counts as the pin.